# Generated code and hand-written code in the Anthropic SDK for TypeScript

Most of the Anthropic SDK for TypeScript (the npm package `@anthropic-ai/sdk`) is generated code: a generator produces it. This shapes how contributors to the anthropics/anthropic-sdk-typescript repository think about where a change belongs.

A manual edit to generated code is not thrown away. The repository's CONTRIBUTING.md states that modifications "will be persisted between generations". The same sentence carries a warning, though: such edits may result in merge conflicts between manual patches and the changes that come from the generator.

Two directories stand outside this process. The generator will never modify the contents of `src/lib/` or of `examples/`. For `examples/`, the guide adds that files there can be freely edited and that new ones can be added.

Documentation follows a separate path. The SDK's documentation lives at platform.claude.com/docs/en/api/sdks/typescript, and the way to suggest a change to it is to open an issue.

One licensing term covers contributions wherever in the repository they land. By contributing, a person agrees that their contributions are licensed under the Apache License, Version 2.0, and the guide points to the repository's `LICENSE` file for the text. A patch to generated code, an addition to `src/lib/` and a new file in `examples/` all fall under that agreement.